An administrator's attestation about a security control can state that the organization meets the control, that it does not meet it, or that it accepts the risk of not meeting it. The Claude Compliance API encodes these as `completed`, `control_failed` and `accepted_risk`, in that order, and its value list also includes `unspecified`. These values fill the `status` and `previous_status` fields of `org_security_control_attestation_updated` activities in `GET /v1/compliance/activities`.